# Troubleshooting: one end customer's usage puts your whole Claude API organization at risk

**Symptom.** You run a product on the Claude API that other people or companies use. The activity of a single customer has raised the prospect of a restriction or ban, and it would fall on your entire organization, including everyone else you serve.

**Cause.** Anthropic ties each Claude API request to the calling organization. Requests made on behalf of your customers arrive under that same organization, whether or not those customers know that Claude powers your product. These customers are called end customers. When their requests carry no user profile ID, one end customer's usage can lead to a restriction or ban on the organization as a whole.

**Fix.** Adopt user profiles, which let Anthropic distinguish one end customer's traffic from your own usage and from the traffic of your other end customers.

1. Create one user profile per end customer. Anthropic assigns each profile an opaque ID, which contains none of the details you supplied.
2. Send that ID with every request you make for that end customer.
3. Check that your end customers' requests carry a user profile ID.

**If profiles already exist.** Creating a profile is only half of the first setup step, because the ID also has to travel with each request. Look for code paths that call the Claude API for an end customer without including the ID, then repeat the check in step 3.

**Expected result.** With traffic separated, a restriction or ban can apply to the one user profile involved instead of to your whole organization. User profiles change the possible scope of enforcement. An individual profile can still be restricted or banned.